`span.outcome_evaluation_ongoing` is a heartbeat event in Claude Managed Agents (beta). It appears on the session event stream while the grader, the separate evaluator that scores an outcome against its rubric, is running, and it carries `outcome_id`. The grader's reasoning is opaque: the heartbeat shows that the grader is working and does not reveal what it is thinking.